Placing another attendee's video on screen is possible in only one of the two Zoom Apps Layers API modes compared in the partner-built Zoom plugin's camera mode example. Immersive mode, the mode that controls the whole meeting view, accepts any participant. Camera mode works on the user's own camera feed and can draw nobody except that user. The call governed by this rule is `drawParticipant`, which the example requests as a capability during configuration (shown here with a shortened capability list):

```javascript
const config = await zoomSdk.config({
  capabilities: [
    'runRenderingContext',
    'drawParticipant', 'clearParticipant'
  ],
  version: '0.16'
});
```